Putting interactive components into a chat does not require a different kind of server. Tools, resources and the wire protocol stay as they are, and UI resources are layered on top. One build then works in Claude, in ChatGPT and in any other host implementing the apps surface. That is the account given by the `build-mcp-app` skill in Anthropic's `mcp-server-dev` plugin, and its name for a standard MCP server extended in this way is an MCP app.